**I run a small advisory practice and a colleague mentioned the Flourish MCP Server. I assumed it was something my clients would use themselves to check their accounts through Claude. Have I got that right?**

The audience named in its Claude marketplace listing, Flourish Financial, is financial advisors, so it is aimed at you and your colleague. According to that listing, the Flourish MCP Server lets advisors securely explore client data directly within Claude. The listing names three kinds of activity: accessing client details, managing invitations and reviewing account information. In each case, the advisor is the person described as doing the work in Claude.